**Choosing who Claude calls Google Cloud as in Claude Tag**

Claude can reach Google Cloud in two ways through a federated connection in Claude Tag: as the federated identity directly, or as a service account. The first needs no entry at all. The second needs an address shaped like `<name>@<project>.iam.gserviceaccount.com`, and neither a default compute nor an App Engine service account qualifies. The optional field that selects between the two is **Service account to act as**.